**250,000 prompts to run through Claude's Message Batches API. One batch?**

No, you need at least three. A single Message Batch holds at most 100,000 batch requests, where a batch request is one individual part of the batch. A split of 100,000, 100,000, and 50,000 would cover your job. The per-batch maximum is identical on the Start, Build, and Scale tiers. What does vary by tier is the processing queue, the number of batch requests that can be waiting at the same time: 200,000 on Start, 300,000 on Build, and 500,000 on Scale. On the Start tier, all 250,000 requests can't be queued at once, so hold some back until earlier ones are processed.